**Q: I'm a recruiter supporting a dozen hiring managers, and each one describes a new role differently. One of them tuned the intake skill in Claude Cowork nicely. Can the rest use her version?**

Yes, she can share it with teammates. Once customized, the `/recruiting-pipeline` skill, which comes from the Human Resources plugin for Claude Cowork, carries her intake questions, leveling guide and spec template. Sharing that version means every hiring manager runs the same intake. For you, the benefit is timing: recruiting receives a complete role spec before the first call instead of after it.